**What `POST /v1/organizations/plugins/{plugin_id}` returns**

`POST /v1/organizations/plugins/{plugin_id}` in the Claude Enterprise Plugins API points members at an existing version and answers with the full plugin object. Nothing is uploaded and no version is created. By the time the response arrives, members already have the change. An excerpt of the returned fields:

```json
{
  "served_version_id": "pluginver_01Jd5sK2nQ8wE4rT6yU1iO3p",
  "served_version_pinned": true,
  "latest_version_id": "pluginver_01Jd5sK2nQ8wE4rT6yU1iO3p",
  "manifest_version": "1.5.0",
  "content_scan": { "status": "completed", "assessment": "pass", "reason": null }
}
```

The object also lists `components`, such as the plugin's skills, commands and MCP servers.